Before a trial request to an OAuth-protected Model Context Protocol (MCP) server through the beta MCP connector in the Messages API, the `authorization_token` field needs a real value. For testing, these steps supply one:

1. Choose SSE or Streamable HTTP as the Transport type and type in the server URL.
2. Select Open Auth Settings, followed by Quick OAuth Flow, and grant authorization.
3. Keep clicking Continue until you see Authentication complete.
4. Copy `access_token` into `authorization_token`.

They take place in the MCP inspector, which needs Node.js and launches with:

```bash
npx @modelcontextprotocol/inspector
```